An email-template designer promises a live preview that grows while Claude Opus 5.6 writes the HTML into a custom tool. The developer switched on early delivery of tool input, but on some runs the preview jumps from empty to finished in a single step. The tool definition includes these two fields:

```json
"eager_input_streaming": true,
"strict": true
```

The pairing explains it. In the Claude API, `eager_input_streaming: true` normally turns off the buffering of a tool's input so that fragments stream as they are generated. On Claude Opus 5.6 and Claude Sonnet 5.6, however, a tool that also sets `strict: true` still has its input checked, and that input can arrive all at once at the end. Incremental fragments are not guaranteed for such a tool on those two models, so the preview code has to work when the whole template lands at once.